The Workable MCP server, the connection between an AI assistant and Workable offered through the Claude marketplace, has a group of tools for departments. Its listing shows five of them:

```
get_departments
create_department
update_department
delete_department
merge_department
```

One tool retrieves departments and uses the plural form in its name. The other four use the singular `department` and are named for the actions of creating, updating, deleting and merging.